The shift-scheduling assistant a developer built on the Claude API is being improved by eval hillclimbing: repeated rounds of changes, each scored on the same eval cases. Her home-made summary scores a crashed attempt as zero and prints `$0` wherever the cost calculation failed, so one variant looks both poor and free.

Claude Platform's hillclimb workflow sets rules for any extra results page, meaning a static HTML page built in addition to `report.html`. Errored and truncated attempts are counted beside the means and never inside them. A mean is taken per case over status-ok reps, then over cases. A cost that could not be computed is written as "not measured", never `$0`. An illustrative row:

| variant | mean | errored | truncated | cost |
|---|---|---|---|---|
| v3 | 0.78 | 2 | 1 | not measured |